**Direct API calls and recording notices with Vapi**

Telling people when a call is recorded is one instruction that Claude receives when it works with Vapi voice AI agents through a marketplace plugin. Another concerns direct API calls, which Claude is told to treat as calls through the Vapi connector are treated: with the user's approval, and with an opening statement that an AI assistant is calling on the user's behalf. Both instructions come from the skills in the Vapi plugin, as its Claude marketplace listing describes them.